**Runs code confirmation for plugin uploads**

The Runs code confirmation is a step in plugin uploads in Claude for Government. Release 2026.09.11.1 changed uploads to ask for it when a plugin's `settings.json` sets anything other than the plugin's default agent or a `$schema` reference. A status line is one example of an entry in `settings.json` that brings up the confirmation.